# How to save and check files generated by Claude Skills

These steps suit a Jupyter notebook that uses the Anthropic Python SDK, the Claude Skills beta and `claude-sonnet-4-6`, arranged like the October 2025 Claude Cookbook Skills notebook. In the code, `client` is an `Anthropic` client and `response` is the result of a `client.beta.messages.create()` call that used the `pdf` skill.

**1. Make the key loadable.** Put `ANTHROPIC_API_KEY=sk-ant-api03-...` in a `.env` file in the notebook's parent directory, then restart the kernel. The same actions resolve `ValueError: ANTHROPIC_API_KEY not found`, and a restart is needed after any edit to `.env`.

**2. Include the Files API beta.** The `betas` list must contain `files-api-2025-04-14`, since the Files API is how generated files are downloaded.

**3. Download at once.** Generated files may last only a limited time on Anthropic's servers. The cookbook supplies its own `file_utils` helpers for fetching them:

```python
from file_utils import download_all_files, extract_file_ids, print_download_summary

file_ids = extract_file_ids(response)
if file_ids:
    results = download_all_files(client, response, output_dir="outputs", prefix="receipt_")
    print_download_summary(results)
```

The first helper returns the file IDs, the second writes the files and returns results with `success`, `output_path` and `size`, and the third prints a report.

**4. Test the header.** For a PDF, read 5 bytes in binary mode and expect `b"%PDF-"`. This is a basic check only.

```python
for result in results:
    if result["success"]:
        with open(result["output_path"], "rb") as f:
            if f.read(5) != b"%PDF-":
                print("May not be a valid PDF:", result["output_path"])
```

**5. Handle a failed download.** On `Error retrieving file: File not found`, consider whether the file's lifetime has passed, check that the `file_id` was extracted correctly, and recheck step 2.